**What to do when a skill draft keeps collecting edge cases**

A skill author who keeps adding one edge case after another has a question to ask: would most of these be better left to the agent's judgment? Exhaustive documentation tends to produce weaker results in Agent Skills than a brief set of steps with one example that works. The Agent Skills recommendation for this is called aiming for moderate detail, and in practice it means concise, stepwise guidance plus a working example in place of a complete catalog of cases.